`pending-approvals-triage` is a skill in the EULER for Partner Managers plugin, listed in the Claude marketplace. Working through EULER MCP tools, it builds a worklist of everything that is awaiting a customer admin's approval. The list is prioritized and sorted by age, and it takes in partner applications, pending referrals and pending deal registrations.